**Defaults in the Zoom plugin's `createMeetingForUser`**

`createMeetingForUser` is the meeting-creation example in the Zoom plugin, part of Anthropic's knowledge-work-plugins repository. Where the caller's `meetingInfo` object omits a value, it falls back to `type` 2 (Scheduled), `duration` 60 and `timezone` 'UTC'. It also fills in five meeting settings, and because `meetingInfo.settings` is spread in last, the caller can override any of them. This part of the request body shows the defaults:

```javascript
type: meetingInfo.type || 2,  // 2 = Scheduled
start_time: meetingInfo.startTime,
duration: meetingInfo.duration || 60,
timezone: meetingInfo.timezone || 'UTC',
agenda: meetingInfo.agenda,
settings: {
  host_video: true,
  participant_video: true,
  join_before_host: false,
  mute_upon_entry: true,
  waiting_room: true,
  ...meetingInfo.settings
}
```